**Repeating "I have a dog" in every search**

Tom, a retired machinist, walks most mornings with his beagle. Whenever he looks for a new route, he adds a reminder that the dog is coming along, because suggestions that exclude dogs are useless to him.

With a trail app such as AllTrails connected to Claude, that reminder may be unnecessary. A connected app is an outside app that Claude can access for a person and suggest when it fits the request. Through memory, Claude draws on context shared in earlier conversations to make those suggestions more relevant. If Tom has already told Claude he has a dog, a later trail search can filter for dog-friendly options by default. All Tom has to do is mention the beagle to Claude in a conversation and then ask for trails as usual.